Reviewing a slide on privately held rivals, a managing director finds empty cells and cannot tell whether the figure is unavailable or was forgotten. Other cells hold numbers with no hint of where they came from or whether they are approximations.

A deck that follows the competitive-analysis skill in Anthropic's anthropics/financial-services repository should avoid both gaps. The skill tells Claude that missing data is never left blank: it shows as "-" or "N/A", and estimates carry an "[E]" flag. Every number also has a citation in this form:

```
[Company] [Document] ([Date])
```

With these rules applied, the director can see which values are absent, which are estimated, and which company document and date stand behind each figure on the slide.